**Q: I heard the research head at Cognition would have trusted several Claude models to run unattended overnight in Devin. Is that right?**

No. According to a claude.com article dated July 10, 2026, Claude Fable 5 was the first model he would trust to leave running overnight. The person in question is Silas Alberti, SVP of Research at Cognition. His team trains and tests the models behind Devin, Cognition's AI software engineer, and he has tested nearly every Claude model inside it. The team has run nearly every Claude generation since the start, so his judgment about Claude Fable 5 rests on comparison with a long line of earlier models.